**Q: I just finished the baseline in the `/claude-api hillclimb` workflow and built the report. There's no Summary tab. Did something break?**

Nothing broke. You can run the eval report builder, full or lite, on the flow directory right after the baseline for a first look. At that point only a single variant is on disk: just `baseline/`, or no `_state.json` yet. In that state the full viewer shows only the Evals and Transcripts tabs. The Summary tab hides itself automatically until there is a second variant to compare, so expect it once a later round's variant is on disk and you rebuild the report.